The Living Documents Protocol is the maintenance schedule in Skill 9, the Meta-Framework of the scientific-problem-selection skill in the bio-research plugin of Anthropic's knowledge-work-plugins repository. Its monthly routine is to update the Decision Tree (Skill 5), log adversities and responses (Skill 6), note new papers or competition, and adjust the timeline if needed. Its quarterly routine is to review the Risk Matrix (Skill 2) and mark assumptions that have been tested, reassess impact (Skill 3), check whether the Parameter Strategy (Skill 4) is still optimal, and update the Integrated Plan (Skill 8).